A version number of `1.0.0` or above that carries no pre-release identifier like `-rc`, `-beta` or `-alpha` is an example of how a Model Context Protocol (MCP) SDK marks a published version as production-ready. That explicit marking on a published version is what counts under the MCP SDK tier rules, which call such a version a stable release. Both Tier 1 and Tier 2 SDKs must have one.